**Q: I deployed `managed-settings.json`, but most of it isn't applying on Macs that also have our Claude Code configuration profile. Don't managed sources stack?**

Not by default. The `managedSourcesBehavior` key defaults to `"first-wins"`, under which Claude Code picks a single managed source by rank and ignores the lower-ranked ones. MDM policy, such as the macOS plist, outranks managed settings files, so the profile is probably the selected source.

There is one carve-out, which may explain why part of your file still works. Some keys are read from every admin source, meaning remote settings, MDM or OS-level policy, and managed settings files. Examples are the sandbox locks and `forceRemoteSettingsRefresh`.

Run `/status` inside Claude Code on an affected Mac. It shows which source was used and which ones were skipped.